A greenhouse monitoring system configures Claude Managed Agents (beta) from Java. Its setup code created the always-allow policy through `ofAlwaysAllow(type)`, and that overload can't be found after moving to Java SDK v3 for Claude API version `2026-10-21`.

Version 3 fills in one-value `type` fields itself and removes their enums, and the shortcuts on a class depend on how many required fields remain. A class left with none loses `of(type)`. Its unions, the types that wrap one of several variants, lose the overload that took the enum. Build such a class with an empty builder:

```java
BetaManagedAgentsAlwaysAllowPolicy.builder().build();
```

A class left with one required field gains a factory method that takes that field. The text blocks carrying sensor summaries can therefore skip the builder, in this form:

```java
BetaManagedAgentsTextBlock.of("Hello Claude!");
```